Two developers on a genealogy research app disagree about where the cache marker belongs in their Ruby requests to Claude. One wants it pinned to the archive guide in the system prompt. The other is tired of code that hunts for the final block whenever the request changes shape.

Prompt caching in the Anthropic Ruby SDK supports both approaches. Manual placement puts `cache_control` on a specific block, which suits the developer who wants it fixed on the guide:

```ruby
system_: [
  { type: "text", text: archive_guide, cache_control: { type: "ephemeral" } }
]
```

Automatic placement uses a top-level `cache_control:` argument on `messages.create`, and the marker then lands on the last cacheable block with no block-hunting code. With either choice, `message.usage.cache_creation_input_tokens` and `message.usage.cache_read_input_tokens` are the fields for verifying cache hits.